**Lab exercise: print every member's spend with the Python SDK**

In this exercise you call the Spend Limits API for a Claude Enterprise organization and check three predictions. You need an Enterprise Admin API key with the `read:spend_limits` scope. Put it in the `ANTHROPIC_API_KEY` environment variable, where Anthropic's SDK and CLI examples read it.

```python
import anthropic

client = anthropic.Anthropic()

effective_limits = client.beta.organization.spend_limits.effective.list(limit=20)

for effective_limit in effective_limits:
    scope = effective_limit.scope
    if scope.type == "user":
        amount = effective_limit.amount or "unlimited"
        print(f"{scope.user_id}: {effective_limit.period_to_date_spend} of {amount}")
```

**Prediction 1: how many members does the loop reach in an organization of 65?** It reaches all 65. The underlying endpoint, `GET /v1/organizations/spend_limits/effective`, covers every current member with the resolved limit, its `source` and period-to-date spend. The argument `limit=20` sizes each page, and the SDK requests the next page as the loop advances. The `ant` CLI pages in the same way.

**Prediction 2: what appears for a member who has no limit?** The line ends in `unlimited`, supplied by the `or` fallback. For other members it shows spend so far against the monthly limit. The code reads `scope.user_id` only after confirming that `scope.type` is `"user"`.

**Prediction 3: does the call work although the code sets no version header?** It does, since the SDK sends `anthropic-version` for you, as the CLI does. A cURL version of this request must include `anthropic-version` explicitly, along with the key in `x-api-key`.

As an extension, consider `GET /v1/organizations/spend_limits/{spend_limit_id}`. Your key can already call it, because it requires the same read scope.